The `tools` list of `client.messages.create(...)` in the Anthropic Python SDK is where a text editor tool definition goes. The definition below limits each file view to 10,000 characters through `max_characters`, which needs `text_editor_20250728` or later and which the application enforces by truncating. `model`, `max_tokens` and `messages` sit beside `tools`.

```python
client = anthropic.Anthropic()

response = client.messages.create(
    model="claude-opus-5-6",
    max_tokens=1024,
    tools=[
        {
            "type": "text_editor_20250728",
            "name": "str_replace_based_edit_tool",
            "max_characters": 10000,
        }
    ],
    messages=[
        {"role": "user", "content": "Can you fix the syntax error in my code?"}
    ],
)
```